**Checking a backdrop shader before trying it**

Before opening the Desktop app's Code tab, you can learn whether a Claude Code mod's shader file has errors. Success reads `shader hooks/glow.ts: runs on any GPU`, while a failure points at a line in `glow.ts` to fix. Seeing `"ui.pointer" is not an event` means the CLI predates v2.1.326 and needs an update, since the CLI is versioned on its own. The command that produces these messages, run in the folder containing the mod, is:

```bash
claude plugin validate ./glow
```